**Website visits triggered by a person's question to Claude**

When someone asks Claude a question, Claude may access a website on that person's behalf. Anthropic assigns this kind of access to a dedicated agent, separate from its training and search-indexing robots, called Claude-User. An owner who does not want pages fetched in answer to user queries can disable that agent. Doing so may make the site less visible in user-directed web search, because Anthropic's system can no longer retrieve its content for those queries.